**Code review: an HTTP utility module moving to `anthropic` Python SDK 1.x**

The module under review was written for a 0.x release:

```python
def describe(transport: anthropic.Transport): ...

client.post("/v1/example", body=b"raw payload", cast_to=httpx.Response)

def is_helper_stream(x):
    return isinstance(x, anthropic.Stream)
```

**The annotation.** `anthropic.Transport` does not exist in 1.x. The SDK's HTTP layer is now `httpx2`, a maintained fork of `httpx`, so annotate with `httpx2.BaseTransport`. Elsewhere in the project, replace `anthropic._types.AsyncTransport` with `httpx2.AsyncBaseTransport`, and use `httpx2.Proxy` where `anthropic.ProxiesTypes` or `anthropic._types.ProxiesDict` appeared.

**The raw request.** On the client's `get`, `post`, `put`, `patch` and `delete` methods, 1.x serialises whatever is passed as `body=` to JSON, without exception. Bytes that should travel as they are go in `content=`, and so do iterators used for streaming uploads. The `cast_to` type also moves to `httpx2`.

**The type check.** This function is meant to recognise objects from `client.messages.stream()`. A compatibility shim used to make `anthropic.Stream` match them and emitted a `DeprecationWarning`. Both are gone in 1.x, so the check now returns `False` for those objects. Test for `MessageStream` from `anthropic.lib.streaming`, or `AsyncMessageStream` where the code tested `AsyncStream`. `Stream` remains correct only for the raw stream that `create(stream=True)` returns.

Requested revision:

```python
from anthropic.lib.streaming import MessageStream

def describe(transport: httpx2.BaseTransport): ...

client.post("/v1/example", content=b"raw payload", cast_to=httpx2.Response)

def is_helper_stream(x):
    return isinstance(x, MessageStream)
```